The /chronology skill of the litigation-legal plugin, in Anthropic's anthropics/claude-for-legal repository, gives two examples of items that belong in `history.md`, counsel's running log for a matter, rather than in the fact timeline `chronology.md`. The first is the issuing of a hold. It goes in `history.md` as an internal action and usually stays out of the chronology, because it is not a fact of the dispute. The second is the drafting of a reserve recommendation memo, which goes in `history.md` only.